Mei wanted to help build one of the Model Context Protocol (MCP) software development kits but did not know any maintainers. Her plan was to hunt for an invitation to some closed room where she assumed the real work happened.

She does not need one. Under SEP-994 (created 2025-07-17), which sets MCP's communication practices, public channels are the default on the MCP Discord server, a server meant for contributors and not for general support. Those open channels cover community engagement and collaborative development, discussion of SDK and tooling development, conversations of Working Groups and Interest Groups, onboarding and guidance on contributing, and office hours and maintainer availability. Mei can start with the onboarding guidance, follow the SDK discussions, and use office hours to reach maintainers.